**Q: `/claude-api cost-optimize` came back with "no changes recommended". Did it break?**

It worked. A Claude API cost-optimization pass ranks candidate levers (ways to cut spend) against a floor, and when none of them clears that ranking floor, the changes deliverable is "no changes recommended". The workflow counts this as a successful outcome and says so plainly instead of manufacturing a lever to fill the space.

The same phrase can appear in the report's closing section on next steps and approvals. That section holds one of three things: a request for measurement budget, an eval prerequisite, or "no changes recommended". You still receive the first deliverable, the cost profile and plan, including the skipped levers and the reasons for skipping them.